Say you gave an end customer a link to connect their Claude Platform user profile in Anthropic's Verification Portal, and no admin or owner opened it and logged in before it lapsed. Repeating the creation call gets them a fresh enrollment link. Doing so has no effect on any older links that are still within their validity period; those stay usable until they expire. What the customer saw in the portal, along with a prompt to request another link from you, is **This invitation has expired**.